A summarization project with Claude raises several practical questions: how to word the prompt, how to pull particular metadata out of a document, what to do when a document exceeds typical token limits, how to score the result automatically, and how to make the next round better than the last. One Claude Cookbook guide addresses all of these, using automated evaluation methods such as ROUGE scores and Promptfoo custom methods. It was published on August 7, 2024 under the title "Summarization with Claude".